A GitHub repository with only one person holding write access is not ready to enforce a starter policy for Claude Approvals, the check that shows who must still approve a pull request. Two such people are a prerequisite. Editing the policy itself means changing `.claude/approvals.yml`, and each starter policy asks for two people on changes under `.claude/`. That holds for "Keep two people on each change" and equally for "Let Claude approve when Code Review passes".